**Q: When is it enough to hand a raw stream to a Claude Files API upload in C#, and when do I need the longer form?**

`BinaryContent`, the type that carries an upload's content in the Anthropic C# SDK, implicit-converts from both `Stream` and `byte[]`. Either can be assigned straight to `File`:

```csharp
Stream pdf = File.OpenRead("doc.pdf");
FileMetadata meta = await client.Files.Upload(new FileUploadParams { File = pdf });
```

Use the longer form when you want to set the file name and content type. Build the object yourself:

```csharp
FileMetadata meta = await client.Files.Upload(new FileUploadParams
{
    File = new BinaryContent
    {
        Stream = File.OpenRead("doc.pdf"),
        FileName = "doc.pdf",
        ContentType = new("application/pdf"),
    },
});
```

In both snippets `client` is an `AnthropicClient`. They need SDK 12.41.0 or later and no beta header.